**How did L'Oréal decide on Claude, and what did it need the model to do?**

L'Oréal chose Claude through testing. Anthropic's "The Enterprise AI Transformation Guide for Retail" says the beauty company ran rigorous auto-evaluation testing, which demonstrated superiority across multiple use cases and particularly on complex analytical tasks. The requirements behind that evaluation were specific: L'Oréal needed AI capable of math, coding and SQL generation, and it needed those capabilities delivered with the accuracy critical for building user trust. The guide ties these needs to the complex financial and analytical work that L'Oréal's teams perform across global markets.